# How to verify a macOS export of Claude Office add-in data

The claude-for-msft-365-install plugin includes `export-addin-data.sh`, a read-only script that copies a user's Claude Office add-in data out of browser storage on a Mac. The macOS stores are SQLite databases, so a copy can be checked against the original with the `sqlite3` command-line tool.

**1. Open the app's container.** Each Office app on macOS runs in its own sandbox container and keeps a separate history. For Excel, go to:

```
~/Library/Containers/com.microsoft.Excel/Data/Library/WebKit/WebsiteData/Default
```

**2. Identify the origin.** An origin is the `scheme://host:port` that the add-in is served from. Every subfolder here represents one origin, and its name is a salted hash. Read the plaintext `origin` file inside a subfolder to learn which origin it holds.

**3. Find the chat history.** Within the origin's folder, chat history is stored at `IndexedDB/<uppercase SHA-256 of "claude-chat-history">`. To check that hash, run:

```bash
printf 'claude-chat-history' | shasum -a 256
```

**4. Total the stored values.** Run this query once on the original database and once on the exported copy:

```bash
sqlite3 <path>/IndexedDB.sqlite3 'SELECT sum(length(value)) FROM Records;'
```

If the two totals match, the copy is whole.

**5. Disregard the collation error.** Both `PRAGMA integrity_check` and `SELECT count(*)` fail on these files with the message `no such collation sequence: IDBKEY`. WebKit registers that collation at runtime, and the `sqlite3` CLI has no way to do the same. The original file produces the identical error, so the message tells you nothing about the copy and should not be read as corruption.